**Review: team onboarding steps for Claude Code with Chrome**

A teammate proposed these steps for connecting the Claude Code CLI to a browser through the Claude in Chrome extension:

```bash
# 1. Install Google Chrome (the only browser that works)
# 2. Add any version of the Claude in Chrome extension
# 3. Authenticate with a long-lived token
claude setup-token
# 4. Start a session with Chrome connected
claude --chrome
```

**Step 1 is too strict.** Google Chrome works, but so do Microsoft Edge and other Chromium-based browsers such as Brave, Arc, Vivaldi, or Opera.

**Step 2 is too loose.** The extension has to be version 1.0.36 or later. It is available in the Chrome Web Store.

**Step 3 must change.** Chrome integration isn't supported with a long-lived token from `claude setup-token`, and an API key isn't supported either. Each person should sign in to Claude Code with `/login`. The steps should also state the plan requirement: a direct Anthropic plan, meaning Pro, Max, Ultra, Team, or Enterprise.

**Step 4 is correct but incomplete.** The first launch with Chrome displays a one-time dialog that introduces the integration and explains how site permissions work. Pressing Enter continues.

Revised version:

```bash
# 1. Use Chrome, Edge, or another Chromium-based browser
# 2. Add Claude in Chrome 1.0.36 or later from the Chrome Web Store
# 3. With a Pro, Max, Ultra, Team, or Enterprise plan,
#    sign in to Claude Code with /login
# 4. Start a session; press Enter at the first-launch dialog
claude --chrome
```